**I'm stitching artifact invitation events from `GET /v1/compliance/activities` into one timeline per invite. What should I join on? I assume every re-invite gets a fresh ID.**

Join on `claude_artifact_invite_id`, the tagged ID of the invitation. In the Compliance API activity feed, the value from a `claude_artifact_invite_created` activity is repeated on the `claude_artifact_invite_accepted`, `claude_artifact_invite_role_updated` and `claude_artifact_invite_revoked` activities for that same invitation.

Your assumption about re-invites is mostly wrong. When the same address is invited again later, the re-invitation keeps the original ID, so one ID can appear on more than one created activity. The exception is an invitation that was accepted with an account whose address differs from the invited one. In that case, do not count on a later re-invitation sharing the earlier ID.